Customers aren't asked to approve every Claude request that a product sends on their behalf. They approve the developer's OAuth app one time, and the product's back end completes the code exchange, trading the one-time code for OAuth tokens. From that point Anthropic can charge the customer's Claude organization for those requests. The arrangement continues until one side, customer or developer, ends it. Linked billing, a beta Claude Platform OAuth feature, calls this lasting tie a connection.